**Q: Can I just give Claude for Government my identity provider's SAML metadata URL so it pulls the config itself?**

No. Claude for Government reads SAML metadata only from what a tenant administrator pastes in, and it never fetches the document from a URL. Download the federation metadata XML file from your identity provider. Then open the SAML section of the single sign-on settings on the tenant's Identity and access page and paste the complete document into the **IdP metadata XML** field.

Check the signing setting on the provider side as well. The provider has to sign the SAML assertion itself, because a signature on the response alone does not meet the requirement.